**My content needs to reflow at 850px, but the framework switches at 768px. I assume changing that breakpoint is a small, local edit?**

Usually it isn't. According to Anthropic's article "Build responsive web layouts", customizing a framework's breakpoints usually requires project-wide configuration changes that affect every responsive utility across the codebase. The article uses this same mismatch as its example: a tablet breakpoint might trigger at 768px when the content needs adjustment at 850px. It presents this as the trade-off of CSS frameworks such as Bootstrap and Tailwind. Their responsive utilities speed up development with consistent breakpoint conventions and pre-tested responsive patterns, but they lock developers into predefined breakpoint systems that may not align with a specific design.